An engineering lead at a mobile carrier wants an assistant for plan shoppers, but the team can't agree on how to run it. Before choosing, he wants to see the same agent built several ways, preferably with a demo close to his industry.

Claude for commerce, the open-source blueprint at https://github.com/anthropics/commerce-agents, gives him that comparison. It covers a shopping agent for customers and a merchant agent for store operators, and it contains three things:

- A working implementation of each agent on the Messages API, the Claude Agent SDK, and Claude Managed Agents.
- Runnable examples for retail, travel, telecom, and entertainment.
- A Claude Code plugin that scaffolds the same design against your own systems.

His team can run the telecom example, read the three implementations side by side, and then use the plugin to scaffold an agent over the carrier's own services. The blueprint is reference code to fork and adapt.